Zoom Video SDK BYOS (Bring Your Own Storage) setup ends with a verification step and a test, per the guide in the Zoom plugin for Claude. During verification, Zoom runs HTTP PUT, GET and LIST operations against the customer's S3 bucket to validate the credentials it was given. The test that follows is to record a Video SDK session and confirm that the recordings show up in the bucket.